**Saw `/v1/files` in our request logs. What are the data handling terms for that path?**

That path belongs to Claude's Files API, which handles uploading, listing, retrieving, downloading and deleting files that you refer to by `file_id`. A call such as `GET /v1/files`, for example, returns a list of files.

Two statuses apply to `/v1/files`. First, it is not eligible for zero data retention (ZDR), and files are retained until they are explicitly deleted or reach their configured expiration. Second, it is not eligible for HIPAA. It is the only endpoint named as applicable for the Files API's data handling status. To trace these calls in application code, look for the SDK's files namespace, such as `client.files` in Python or TypeScript.